# How to add a connector from Claude's Connectors directory

A connector links Claude to an outside service such as a calendar or an issue tracker. These steps apply to claude.ai and the Claude desktop app. On a Team or Enterprise plan, an Owner must first add the connector for your organization.

1. **Open the directory.** Go to https://claude.ai/customize/connectors, where connectors from Anthropic and other providers are listed. In the desktop app, select **Customize** in the sidebar, then **Connectors**, or select **Plugins** if the sidebar shows that instead.
2. **Find the listing.** Select **Discover** if you see it. Type the service's name in the search box or look through the categories, then select the connector to open its page. Every listing is labeled either Verified or Community.
3. **Start connecting.** The page shows **Connect to Claude** or **Add**. Select whichever is there. If the connector asks for details first, such as a server URL or the region where your account is hosted, enter them and continue.
4. **Pick a login if asked.** Claude may ask **How do you want to sign in?** Choose **Continue with Claude** to sign up or sign back in with your Claude account. Choose **Use a different login** for any other login.
5. **Approve access.** The service's sign-in page opens in the same browser tab on claude.ai, and in your browser when you start from the desktop app. Sign in, review the access that Claude asks for, and approve it. A connector without sign-in skips this page and connects as soon as you select the button.
6. **Check the result.** Back in Claude, open https://claude.ai/customize/connectors/yours. The connector appears in that list with no **Connect** button.